The status-report skill in Anthropic's Operations plugin includes a Key Metrics table and an In Progress table in its template. Key Metrics gives each KPI a target, an actual value, a trend (up, down or flat) and a green/yellow/red status. In Progress records the item, owner, status, ETA and notes.

```markdown
### Key Metrics
| Metric | Target | Actual | Trend | Status |
|---|---|---|---|---|
| [KPI] | [Target] | [Actual] | [up/down/flat] | 🟢/🟡/🔴 |

### In Progress
| Item | Owner | Status | ETA | Notes |
|---|---|---|---|---|
| [Item] | [Person] | [Status] | [Date] | [Context] |
```